**Q: Say I change my agent's prompt on Claude Managed Agents and results get worse. My understanding is that I can point sessions back at the old version. True?**

True, and `CMA_prompt_versioning_and_rollback.ipynb` in the anthropics/claude-cookbooks repository demonstrates it. The notebook teaches server-side prompt versioning as a sequence: create v1, evaluate it against a labelled test set, ship v2, detect a regression, and roll back by pinning sessions to version 1.

On the API side, it covers `agents.update` and version pinning on `sessions.create`. It also takes up a process question, namely where the review gate moves when prompts are not code.